Plugins that a project enables but that you never installed may be absent from an interactive Claude Code session; installing them or running `/reload-plugins` is the fix. The cause is a change from December 16, 2026, in version 2.1.349. Interactive sessions ceased to load uninstalled plugins at the point when a project's extra marketplaces, declared in `extraKnownMarketplaces`, were set up. The list affected was the project's `enabledPlugins`.